A market analyst built a research agent that hands parts of its job to subagents, which are helper agents working under the main one. Reading the message stream, she finds that a foreground helper's text and reasoning are missing, so she can't tell why it reached a weak conclusion.

This is the default behavior in the Python Agent SDK: Claude Code omits the text and thinking blocks of a subagent that runs in the foreground. Setting `forward_subagent_text=True` in `ClaudeAgentOptions` (default `False`) forwards subagent text and thinking blocks in the message stream.

```python
from claude_agent_sdk import ClaudeAgentOptions

options = ClaudeAgentOptions(forward_subagent_text=True)
```

The option requires Python Agent SDK 0.2.140 or later, so she checks her installed version of `claude-agent-sdk` before turning it on.